Duplicate charges, fees nobody expected, and a bill that has risen gradually over the year are all easy to overlook. A user can ask Claude whether anything looks off, and it will read across all of the connected accounts and can point such items out. The capability belongs to Personal Finance in Claude, which Anthropic announced on November 5, 2026.